**Q: I changed the email attribute for our Claude app in Google Admin once. Doesn't that cover both provisioning and login?**

No. In the Google Admin console, SCIM auto-provisioning (which creates seats) and SAML attribute mapping (which is part of single sign-on) are configured separately. They sit on separate tabs within the same Claude app and can pull from different address fields. Admins sometimes update one and miss the other, leaving Claude with two email values that it cannot match. Verify both locations rather than only the tab you edited. This applies to Claude Enterprise plans and Console organizations using SCIM provisioning with Google Workspace; Team plans don't have SCIM provisioning.